Consider a hypothetical résumé scoring model trained on a company's past hires. If those hires were demographically homogeneous, candidates from underrepresented groups could systematically receive lower scores. Stated that way, the risk identifies the training data, the condition and the people affected, which the single word "Bias" does not do. Anthropic's aia-generation skill, the AI impact assessment skill in the claude-for-legal repository's ai-governance-legal plugin, uses this scenario as the better replacement for an entry it calls too vague.